A recipe website written in PHP wants a short summary for each of its stored recipes. The developer has decided to submit them all together, but he is unsure how to describe one recipe's request inside the group and how to label it. With the Message Batches API in the Claude API PHP SDK, each request entry is an array with two parts. The `customID` is the label that he picks for that request. The `params` array holds the message parameters, such as `model`, `maxTokens` and `messages`.

```php
$batch = $client->messages->batches->create(requests: [
    [
        'customID' => 'req-1',
        'params' => [
            'model' => 'claude-opus-5-6',
            'maxTokens' => 1024,
            'messages' => [...],
        ],
    ],
]);
```

The model name and token limit go inside `params`, while `customID` sits beside `params` at the top level of the entry.